The diagnostics prompt in the support-desk example of Anthropic's single-agent-loop-kit repository tells its agent how to work through a device log. First it says "Fetch the device log for the serial number." It then ranks the log's lines: "Error codes that matter are on ERR lines. WARN lines are informational." The agent is to look up every error code it finds. This prompt is part of the `app/` system for the made-up company Tamberwick Home, which is meant for auditing, has gaps left in, and should not be copied as a starting point.